**Q: What's the full checklist for making a computer or browser toolset load on demand through tool search?**

On the Claude Messages API, tool search loads and expands a client toolset as one definition, which leads to four rules:

1. Set `defer_loading` on each member inside `configs`. Setting it on the entry returns an `invalid_request_error`.
2. Give all enabled members the same value. Mixed values return the same error.
3. When every enabled member defers, declare a tool search tool in the same request, and don't defer that tool. Nothing else can surface the toolset.
4. Keep `cache_control` off the deferred toolset entry and put the breakpoint on a non-deferred tool, because deferred definitions are not part of the cached prefix.

The rules cover both `computer_toolset_20260801` and `browser_toolset_20260801`.